# Post-incident review: false mismatches from a new Security posture job

**System.** A daily job compares attestation activities from the Claude Compliance API Activity Feed, stored in a SIEM (security information and event management) system, with the Security posture endpoint's current results. Its first release reported mismatches that did not exist.

**Cause 1: the join key.** The job joined `organization_id` to `organization_id`. The activity's field of that name carries an `org_` prefix; the value equal to the response's `organization_id` is in the activity's `organization_uuid`. The control join, `controls[].id` to `control`, also lacked its one exception: activities that name `mdm_cowork_required_organization` belong to `mdm_chat_required_organization`.

**Cause 2: string comparison.** `attestation.attested_at` was tested against `created_at` as text. The two must be compared as times, using the newest `attested`, `changed`, or `renewed` activity. A Match also needs `state` `in_force` and paired statuses:

| Activity `status` | Response `status` |
| --- | --- |
| `completed` | `attested_completed` |
| `accepted_risk` | `attested_accepted_risk` or `failed_check_accepted_risk` |
| `control_failed` | no pairing |

Equal times and `in_force` with unpaired statuses give a Look into verdict. The team now contacts Anthropic support once, after the next run that reads the organization repeats the result.

**Cause 3: failures logged as changes.** Calls that ended in 429 were recorded as changed results. A failed call is not a change. The job now paces requests, handles 429 responses, and marks an organization as not read when its calls still fail after retries. A 404, which comes back on every run for an organization the endpoint does not serve, gets the same mark. A run that did not read an organization leaves any pending Look into wait as it was: it does not count, and the wait does not restart.